**Q: How do I turn on quick write dictation in Claude Desktop?**

Open Claude Desktop and go to Settings > Desktop app. Find the Quick write heading there and turn on the setting named Dictate anywhere. That switch enables quick write, the feature announced in beta on December 17, 2026, that lets you dictate with Claude into other apps on your computer. Mac users have one more step: macOS will ask for Accessibility and Microphone access, and you need to allow both when prompted. One exception applies: a computer with a Claude device policy keeps quick write off until an admin turns it on.